A repository's Claude Code Review configuration can have the status "active" or "disabled". If an update sets one of these, the Compliance API feed at `GET /v1/compliance/activities` shows the post-change value in `status`; an update that set no status leaves the field out. An updated trigger mode shows up in the optional `trigger_mode` field, while `config_id`, `repo_name` and `repo_owner` say which configuration changed. All of this belongs to the `claude_code_review_repository_updated` activity.